Rashid maintains integrations for a manufacturing firm. He suspects that event notifications from the firm's code server are failing their authenticity check, but he has no record showing when it happens or which connection is involved.

The Compliance API activity feed logs these failures. A `ghe_webhook_signature_invalid` activity, returned as a `GheWebhookSignatureInvalid` object, records that webhook signature validation failed. GHE stands for GitHub Enterprise. To list only these failures, Rashid calls:

```
GET /v1/compliance/activities?activity_types[]=ghe_webhook_signature_invalid
```

Every entry carries an `actor` and a `ghe_configuration_id` string, which points to the GHE configuration concerned. The optional `created_at` field lets him build a timeline. He can set that timeline beside `ghe_configuration_updated` entries for the same ID, whose `webhook_secret_updated` flag shows whether the webhook secret was replaced.